An auto parts retailer feeds a supplier catalog to Claude, and the request fails even though the page count is under the limit. The catalog is packed with tiny print, intricate tables and product photos. The developer already uploads it through the Files API and refers to it by `file_id`, which has not helped.

This is a known behavior of PDF support on Claude Platform. Dense PDFs, meaning those with many small-font pages, complex tables or heavy graphics, can fill the model's context window before the page limit is reached. Requests with large PDFs can also fail short of that limit, even with the Files API.

Two remedies are worth trying. The first is to split the catalog into sections and send them separately. The second, for large files, is to downsample the embedded images, which can help because Claude processes each page as an image.